**Watching Claude API rate limit usage in the Claude Console**

The Claude API limits how many input tokens and output tokens an organization can use per minute. To see how close you come to those ceilings, open the Usage page of the Claude Console at platform.claude.com/spending/api-usage. Alongside its token and request charts, the page has two charts devoted to rate limits, each drawn for a given rate limit, such as the one for a particular model.

The first, "Rate Limit - Input Tokens", plots three things: the hourly maximum of uncached input tokens per minute, your current input tokens per minute limit, and the cache rate. The cache rate is the percentage of input tokens that were read from the cache. The second, "Rate Limit - Output Tokens", plots two: the hourly maximum of output tokens per minute and your current output tokens per minute limit.

Together the charts serve four purposes. They show how much headroom you have to grow, they reveal when you may be at peak use, they help you work out what rate limits to ask for, and they help you learn how to improve your caching rates.

When the hourly peaks approach the limit line, the next step is on a different page. Go to the Rate limits page at platform.claude.com/spending/rate-limits and choose **Request tier increase**, which covers both higher rate limits and a higher monthly spend cap (the most your organization can spend on the API in a calendar month). Anthropic support at support.claude.com can also raise limits, and it is the place to go when the need is urgent.